`FileUploadParams.builder()` in the Claude Java SDK gathers the inputs for an upload to the Claude Files API, and its `.file(...)` method is not limited to paths. Besides `.file(Paths.get("/path/to/doc.pdf"))`, it accepts `.file(byte[])` for content already in memory and `.file(InputStream)` for content read from a stream. The finished parameters go to `client.files().upload(...)`, which needs no beta header on SDK 2.56.0 or later.

```java
// pdfBytes is a byte[]
FileMetadata meta = client.files().upload(
    FileUploadParams.builder()
        .file(pdfBytes)
        .build());
```